**Worked example: a minimal request and its terminal value**

Suppose an analyst using the dcf-model skill from Anthropic's anthropics/financial-services repository asks Claude for a discounted cash flow (DCF) valuation, gives the ticker AAPL, and writes "use consensus" for growth. That request meets the skill's minimum, which is a ticker symbol or company name plus either revenue growth rates for the projection period or that phrase.

The analyst skipped the optional parameters. The skill's defaults therefore set a 5-year projection period and a terminal growth rate of 2.5-3.0%. The analyst could also have supplied Bear/Base/Bull growth and margin cases, or specific inputs for the weighted average cost of capital (WACC) if the capital asset pricing model (CAPM) were not being used.

The growth assumptions can now be checked against the flaws the skill lists. Terminal growth must be compared with WACC, because a terminal rate above WACC creates infinite value. The projected rates should be consistent with historical performance, respect industry growth constraints and align with unit economics, and any margin expansion needs an operational justification.

Next is the terminal value itself. If it came to 85% of enterprise value, it would exceed the 80% level that the skill says suggests over-reliance on the terminal value. Three other mistakes on the skill's list also apply at this step: choosing the wrong growth method between perpetuity and exit multiple, using terminal margins that are inconsistent with steady-state assumptions, and discounting the terminal value over the wrong period.